When a duties test for an overtime exemption is borderline, the suggested wording is: "The duties test is borderline — this role could go either way. Recommend classifying as non-exempt to be safe, or getting a formal opinion." Clear answers are to be called clear, recently amended rules flagged with a note to confirm the effective date, and unverified currency admitted rather than guessed at. These directions to Claude make up Step 3, "The flag," of the wage-hour-qa skill in the employment-legal plugin of Anthropic's claude-for-legal repository.